**Planning the work for a safe browser agent**

When splitting tasks on a team, give the driver author request interception, checked with the same rules as the URL policy. Give whoever owns deployment the container egress policy and a dedicated container or VM per session for the browser host. The remaining three safeguards are configuration that the SDK applies for Claude's browser toolset (beta, Python and TypeScript): a URL policy, upload and download confinement or uploads kept off, and a `confirm` callable that gates consequential members.